**Showing progress while thinking text is withheld**

An application that streams from the beta Claude Messages API with thinking text withheld, for instance with `thinking.display` set to `"omitted"`, can still show a progress indicator. With the `thinking-token-count-2026-05-13` beta set, `thinking_delta` events carry an estimate of thinking tokens produced since the last count, and the client adds these numbers up over the response. A number appears only if text is withheld and a count is due; otherwise the value is `null`. This field is named `estimated_tokens`.